# How to print footnote-style references from Claude API citations (Python SDK)

With the citations feature of the Claude API, you attach documents with `"citations": {"enabled": True}` and the response arrives as a list of content blocks, some of which carry structured citation objects. Citations work on all current Claude models. The Claude Cookbook's helper `visualize_citations(response)` converts that structure into prose with numbered markers and a reference list, much like an academic paper. A compact version of the approach follows.

1. Walk through `response.content` and handle only blocks whose `type` is `"text"`.
2. Test `hasattr(content, "citations") and content.citations`. Connecting sentences often cite nothing, and those blocks go into the output unchanged.
3. For a cited block, append one marker such as ` [1]` per citation to the end of its text.
4. Close with one reference line per unique citation, built from `cited_text` and `document_title`.

```python
def render(response):
    numbers, refs, out = {}, [], ""
    for content in response.content:
        if content.type == "text":
            text = content.text
            if hasattr(content, "citations") and content.citations:
                for citation in content.citations:
                    doc_title = citation.document_title
                    cited_text = " ".join(citation.cited_text.split())
                    key = f"{doc_title}:{cited_text}"
                    if key not in numbers:
                        numbers[key] = len(numbers) + 1
                        refs.append(f'[{numbers[key]}] "{cited_text}" found in "{doc_title}"')
                    text += f" [{numbers[key]}]"
            out += text
    return out + "\n\n" + "\n".join(refs)
```

The inner loop is needed because one block may hold several citations. In the Cookbook's support-bot example for the made-up company PetWorld, in a notebook that uses `claude-sonnet-5-5`, the passage about tracking emails ends in `[1] [2]`. Both numbers lead to sentences from the article "Order Tracking Information", and the first reference prints as:

```
[1] "Once your order ships, you'll receive an email with a tracking number." found in "Order Tracking Information"
```